**Is it OK to add `googleapis.com` hosts to the `gcp_id_token` entry in my self-hosted Agent Proxy's secrets file?**

Leave them out. Claude Code's self-hosted Agent Proxy has blocks for dangerous cloud calls, set with `SELF_HOSTED_AGENT_PROXY_BLOCK_DANGEROUS_CLOUD_CALLS`, and most of those blocks don't cover an entry with `identity: gcp_id_token`. For that reason, Google's API hosts shouldn't appear in that entry's `allowed_hosts`.

```yaml
gcp-id:
  identity: gcp_id_token
  allowed_hosts: [example.com]
```

Google API hosts such as `storage.googleapis.com` belong in a `gcp_access_token` entry, which should list only Google's API hosts. The blocks themselves are off by default and best effort, so treat the identity's permissions as the actual limit.